Verify who you are, explain your security work, and accept the terms: those are the steps an applicant completes for Defense Access in Anthropic's Cyber Verification Program (CVP). Organizations go through business verification for the first step. The written explanation isn't unique to this tier. Applicants for Red Team Access and Specialized Access must likewise say what their team does and how they plan to use Claude, so it's worth drafting in advance for any CVP application.